**Q: How do I make a Claude Enterprise connector read-only?**

Block its write and delete tools. In Claude Enterprise, each of a connector's write and delete tools carries one of three settings: **Always allow**, **Needs approval**, or **Blocked**. Setting them to Blocked holds the connector read-only, so Claude can still fetch and search in the connected application but can't change anything there. Cover the delete tools as well as the write tools, since each one is set separately. Access depth (read-only or read-write) is one of the controls an Owner or Primary Owner holds, and it applies where the connector offers it.